# Design note: a Compliance API collector for a Claude Enterprise tenant

This note sketches a service that a security team might build to move Claude data into its own tooling. Feeding events downstream is one of the purposes of the Compliance API, alongside auditing activity and retrieving or deleting content. Claude Enterprise and Claude Console customers both have programmatic access to the Activity Feed.

**Tenant model.** The collector should represent one parent organization at the top, since that container centralizes identity. Beneath it are linked organizations of two kinds: claude.ai organizations for chatting and storing content, and Claude Console organizations for managing Claude API workloads.

**Directory stage.** With a key that covers the parent organization, the directory endpoints for organizations, users, roles, and groups return data from all linked organizations. Both kinds are included.

**Content stage.** The endpoints for chats, files, projects, project attachments, and sessions are narrower, because they serve only Claude Enterprise data. Chats, files, and projects come from claude.ai.

**Event stage.** Activity Feed responses wrap an array of `Activity` records in `data`, next to `has_more`, `first_id`, and `last_id`. A record of type `claude_chat_created` looks like this:

```json
{
  "id": "activity_01DeFgHjKmNpQrStUvWxYzAb",
  "created_at": "2026-04-10T08:09:10Z",
  "organization_id": "org_01Wv6QeBcDfGhJkLmNpQrSt8",
  "organization_uuid": "abcdef01-2345-6789-abcd-ef0123456789",
  "actor": {
    "type": "user_actor",
    "email_address": "user@example.com",
    "user_id": "user_01TuVwXyZaBcDeFgH2JkLmN4",
    "ip_address": "192.0.2.34",
    "user_agent": "Mozilla/5.0..."
  },
  "type": "claude_chat_created",
  "claude_chat_id": "claude_chat_01CdEfGhJkMnPqRsTuVwXyZa",
  "claude_project_id": "claude_proj_01KGp4eZNug9ri4kE35RSppq"
}
```

**Throughput.** The three stages compete for one allowance. All `/v1/compliance/*` endpoints together get 600 requests per minute for the parent organization, so the scheduler should budget the stages jointly.